A developer making a log analysis assistant wants Claude to run `grep` and `wc` over files on her own machine. She has started drafting a custom shell tool with its own description and input schema.

The Claude API has an Anthropic-defined bash tool, and Anthropic's orchestration mode example declares it with just two fields, a type and a name. In Python:

```python
BASH_TOOL = {"type": "bash_20250124", "name": "bash"}
```

That dictionary goes in the request's `tools` list, beside any custom tools. The custom tools in the example each supply a `description` and an `input_schema`; the bash declaration supplies neither.

Execution stays with the application. The example's own code reads the command from the tool call and runs it locally through Python's `subprocess.run`. The log assistant needs a comparable handler of its own, and she can discard the hand-written schema.